Ingrid built a Claude Code mod that shows a checklist pane with a button that dismisses it. She wants an automated check that the pane closes, and her first idea is to call the closing function straight from the test.

That approach doesn't work with `claude plugin test`. Closing the pane is `ui.close`, a call in the mods API, which is the interface that a mod's hooks receive. The `$` passed to a test function is a separate object that acts as Claude Code and fires events such as `tool.call` through the mod's hooks. A test can't fire a mods API call such as `ui.close` directly.

The call has to be triggered through the mod. In Ingrid's case, the test presses the button that closes the pane, and her mod's own code makes the `ui.close` call.